A game studio generates character dialogue with Claude Mythos Preview and keeps the processing on US servers. Management proposes shifting the workload to one of the cloud-hosted offerings, and the developer checks whether the location setting carries over.

The setting is `inference_geo`, part of Claude Platform data residency, which determines where model inference runs. Claude Mythos Preview is listed as supporting it only on the Claude API, where both the Messages API and Claude Managed Agents include the model. It is absent from the data residency lists for Claude Platform on AWS and for Claude Models on Google Cloud (Anthropic managed).

The studio can remain on the Claude API and keep sending `inference_geo: "us"`, or change models. Google Cloud (Anthropic managed) lists Claude Mythos 5.2, 5.1 and 5 through the Messages API. Claude Platform on AWS lists no Mythos models but includes Claude Opus 5.6.